A secret key has to be carried from a Firefox add-on's settings page into an extension's configuration, and this copy-and-paste step is part of setting up Firefox Control, the Claude marketplace plugin that gives AI assistants access to Mozilla Firefox. Installing the Firefox add-on comes first. There is no need to hunt for the settings page holding the key, because it opens automatically.